WRTN, a consumer AI aggregator in South Korea and Japan, applies Claude to productivity by helping users make their written communication more natural and polished. "We use Claude for rewriting," said CPO and co-founder Djay Lee in Anthropic's case study on the company, which does not specify a Claude model version. Lee credited Claude's ability to understand and maintain context with making it effective.